**Q: Designing a warehouse table for Cowork usage. Which columns do I need for the per-user analytics rows?**

Plan for seventeen. The Claude API's List User Activity endpoint (`GET /v1/organizations/analytics/users`, for Claude Enterprise organizations) reports a user's Cowork activity in `cowork_metrics`, and its example response lists these fields:

- Sessions, messages and actions: `distinct_session_count`, `message_count`, `action_count`, `dispatch_turn_count`
- Connectors: `connectors_used_count`, `distinct_connectors_used_count`
- Plugins: `plugins_used_count`, `distinct_plugins_used_count`
- Skills: `skills_used_count`, `distinct_skills_used_count`
- Artifacts and file edits: `artifacts_created_count`, `file_edit_count`, `sessions_with_file_edits_count`
- Tools: `edit_tool_count`, `multi_edit_tool_count`, `notebook_edit_tool_count`, `write_tool_count`

The API key you call it with needs the `read:analytics` scope.